Copying project names onto a sticky note was how a landscaping firm's developer tracked which containers were old and which were new while updating the crew-scheduling connection to Claude.

The no-gap Docker Compose procedure for an MCP tunnel in Claude Enterprise, which runs a second Compose project beside the first on one host, keeps both names in shell variables:

```bash
OLD=$(docker compose config | sed -n 's/^name: //p'); NEW=mcp-tunnel-$(date +%s)
```

`OLD` records the running project's name from the output of `docker compose config`. `NEW` is `mcp-tunnel-` followed by a timestamp. Later commands choose a project with `-p "${NEW:?}"` or `-p "${OLD:?}"`:

```bash
docker compose -p "${NEW:?}" logs mcp-proxy
docker compose -p "${OLD:?}" stop tunnel-client
```

Run all steps in one shell, in the install's deployment directory, so that the variables stay set. The procedure applies only when its four conditions hold: client limit, allowed services, allowed file settings and the MCP servers' network.